Legacy Zero Data Retention (ZDR) changes the path to Enterprise Frontier Safeguards (EFS, in beta) when the same company also has a Business Associate Agreement (BAA) with Anthropic. With both arrangements in place, the company uses EFS in a new organization. It must not confirm that its current organization is free of protected health information (PHI). That prohibition covers both channels: the Verification Portal, which is Anthropic's site for applying to programs, and the company's account team.